# Case study: four developers answer Claude Code's 400K prompt

Four developers see Claude Code's one-time prompt **Autocompact now defaults to 400k tokens**. It concerns `auto`, the default and recommended auto-compact window, which Anthropic tunes per model for cost and performance. On the Fable models, Sonnet 5 and later, Haiku 5.5, and Opus 4.7 and later, `auto` is 400K, with compaction at about 367K tokens or later in some cases. Each developer has Opus 5.6 on `auto` and 500K saved for Sonnet 5.6, which is the current model.

**Ana picks Apply (all models).** Both models end up on `auto`, and her saved 500K is gone.

**Ben picks Apply for the current model only.** Sonnet 5.6 moves to `auto`. Opus 5.6 was on `auto`, so it gets 1M saved. Had Ben saved a size for it, that size would have stayed.

**Chen picks Keep.** Sonnet 5.6 stays at 500K. Opus 5.6, which is in his `/model` picker and was on `auto`, gets 1M saved. When he switches to a model version released later, he has no saved size for it.

**Dee closes the prompt.** No setting changes. Sonnet 5.6 keeps 500K, and Opus 5.6 remains on `auto` and compacts near 400K.

The next morning Ana starts a session with `claude --resume` on a conversation that is already past 400K tokens. A session that begins by resuming such a conversation on a current native 1M model uses a 1M window until the conversation compacts, so it keeps running past 400K.

Dee later decides that she wants the full window on Opus 5.6. She switches to it and runs `/autocompact 1M`; `/autocompact auto` would reverse the choice for that model.